A Claude Console session on Claude Platform on AWS is scoped to the organization you signed in to, and it can't be switched to another one. Access is federated through AWS IAM, so a different organization is reached by signing out of the Claude Console and authenticating again through the AWS Console. Use the IAM role for the AWS account of the organization you want to open.